To see what a Claude Code plugin contributes and how many tokens it is projected to cost, ask for its details from your shell or a script. The subcommand for this is `plugin details`, which prints an inventory of the plugin's components along with the projected token cost of a loaded plugin. You identify the plugin by its bare name, such as `formatter`, or by an id in the form `name@marketplace`.

```bash
claude plugin details <name>
```